You added a few lines of logging to a small browser driver, and now Claude is offered operations that the driver never implemented. With the beta browser toolset (Anthropic Python and TypeScript SDKs), this is expected. A driver serving three members, or operations, ends up offering all the members that are on by default, because the SDK now regards each one as implemented. The fix is to turn the unserved members off in `configs` ahead of use. The cause is where the logging lives: an override of `execute`.